The agent `version` is optional when creating a session, a stateful interaction with an agent, in Claude Managed Agents. Without it, or with the string shorthand `agent="agent_abc123"`, the session uses whichever version is latest at session-creation time. The object form `{type: "agent", id, version: N}` pins version N for reproducibility.

With the Python SDK's beta client, the shorthand looks like this:

```python
session = client.beta.sessions.create(
    agent="agent_abc123",
    environment_id=environment_id,
)
```